"Is carrying Claude's reasoning between turns a beta thing?" asks the lead on a craft brewery's batch-planning tool, who wants only settled features in production.

The feature is preserved thinking, which determines whether a model can use a thinking block sent back from an earlier turn. Its status is stable, on these models:

- `claude-fable-5-2`, `claude-fable-5-1`
- `claude-mythos-5-2`, `claude-mythos-5-1`
- `claude-opus-5-6`, `claude-opus-5-5`
- `claude-sonnet-5-6`, `claude-sonnet-5-5`
- `claude-haiku-5-5`

It is also stable on each of these platforms: the Claude API, Amazon Bedrock, Amazon Bedrock (bedrock-runtime), Claude Platform on AWS, Microsoft Foundry, and Claude Models on Google Cloud in both the Anthropic managed and Google managed forms. With any listed model on any listed platform, the brewery's code should send assistant turns back exactly as returned and only add to the conversation.